**Mailchimp's connected. Can outreach-composer send through it?**

No. In the outreach-composer skill from Anthropic's small-business plugin, Mailchimp is "a drafting destination, not a send route." When Mailchimp is connected, a sequence that you have approved can be saved there as campaign content. The skill states that it cannot send this way: nothing it puts into Mailchimp goes out on its own. Scheduling happens in Mailchimp, and the owner is the one who presses send there. The connection therefore gives you a place to store approved copy, and the final step remains a manual one inside Mailchimp.